`{"type": "enabled"}` is a value of the `state` parameter in the Claude API's Update a Telemetry Destination endpoint (`TelemetryDestinationStateEnabledParams`). It starts deliveries to the destination, an organization's OpenTelemetry export target, again. Enabling doesn't reset `delivery_health`, the part of the destination object that holds `last_error`, `last_error_at` and `last_success_at` for traces.

```json
{"state": {"type": "enabled"}}
```